**Which platform leaves a retired bucket in your care?**

Deleting a storage destination normally ends the **Draining** status of a customer-owned Amazon S3 bucket, the status shown after the bucket comes off all workspaces. One platform doesn't offer that exit for a destination that a workspace has used, so the bucket goes on draining and your plans should include retaining it and leaving Anthropic's access in place. That platform is Claude Platform on AWS, and the feature is the Enterprise Frontier Safeguards beta.